An online grocery store uses Claude from a C# backend for two jobs: tagging products by aisle and drafting weekly meal plans from a shopper's pantry. The team sends both jobs with identical settings and wants a way to trade cost against quality separately for each one.

On the Claude API, the effort setting suits this. The C# SDK defines four values: `Effort.Low`, `Effort.Medium`, `Effort.High` and `Effort.Max`. Combining effort with adaptive thinking, written as `Thinking = new ThinkingConfigAdaptive()`, gives cost-quality control. Effort goes under `OutputConfig`, while `Thinking` is set beside it on `MessageCreateParams`.

```csharp
// Aisle tagging request
Thinking = new ThinkingConfigAdaptive(),
OutputConfig = new OutputConfig { Effort = Effort.Low },

// Meal plan request
Thinking = new ThinkingConfigAdaptive(),
OutputConfig = new OutputConfig { Effort = Effort.High },
```

The team picks one of the four values for each kind of request.